**Our small Git box struggles when many agents clone at the same time. Is there a throttle in self-hosted Claude Managed Agents?**

Yes, lower `git.max_concurrent_transfers` (`CMA_GIT__MAX_CONCURRENT_TRANSFERS`). It's the largest number of Git requests that one self-hosted Claude Managed Agents server carries at once. The default is `32`, and you can go as low as `1`.

Bear in mind that the number applies to each server. If you run three servers and set `4`, each of the three can carry four Git requests at the same moment, so pick the value with your server count in mind. Restart the servers after you edit the settings file.